**Department and cost center SCIM attributes for Claude smart reports**

Department and cost center are user attributes that a Claude Enterprise organization can push from its identity provider (IdP) over SCIM, then use to filter smart reports, Claude's analyses of team usage. They help when IdP groups don't map to functional teams. Most IdPs can map their own department and cost center fields in the SCIM app configuration. After values start flowing, they show up as filter options when you create a new report.